**Q: What does a `StructuredOutput` call look like in the Agent SDK message stream?**

In the Claude Agent SDK, each call shows up as a pair of blocks. `StructuredOutput` is the tool that Claude Code adds when you set `outputFormat` (TypeScript) or `output_format` (Python), and the agent uses it to deliver its answer.

1. A `tool_use` block with the name `StructuredOutput`. Its input is the object that the agent built for your schema.
2. A `tool_result` block with this text:

```text
Structured output provided successfully
```

The exception is an object that fails to match the schema. In that case the `tool_result` carries `is_error: true` instead, and the agent makes another call. For the data itself, use `structured_output` on the result message.